**Q: I found an `org_creation_blocked` entry in our Compliance API activity feed. Does that always mean a block was switched on?**

No. The activity type is the same in both directions, so you need to read its optional `reason` field. In results from GET `/v1/compliance/activities`, `reason` is "blocked" when the organization started preventing users with an email address at one of its verified domains from creating new organizations. It is "unblocked" when the organization stopped preventing that. An entry named `org_creation_blocked` can therefore record the lifting of the restriction. Because `reason` is an optional string that can also be null, your parsing code should handle entries where it has no value.